An observability specialist is retiring an old monitoring backend. Before removing it from her company's Anthropic organization, she wants to see how recent deliveries went, shrink the set of workspaces it serves, and finally drop it.

In the Claude API, a telemetry destination is a registered OpenTelemetry destination, and all three steps use one path with different methods:

```
GET    /v1/organizations/telemetry_destinations/{destination_id}
POST   /v1/organizations/telemetry_destinations/{destination_id}
DELETE /v1/organizations/telemetry_destinations/{destination_id}
```

`GET` reads the destination's configuration, state and most recent delivery results, which answers her first question. `POST` changes its settings, its state or which workspaces it covers, so she can reduce its coverage. `DELETE` deletes the destination and its workspace list, which completes the retirement and removes the list along with the destination itself.